**Q: The API is rejecting my Claude Code requests on Microsoft Foundry with `The requested model is not available from any serving location permitted for this request`. How do I get working again?**

Switch to a deployment of an earlier model version. Make the change in the place where you chose the current model, either where you set it or where you pinned it. On Microsoft Foundry, pinning means putting a deployment name in a model variable such as `ANTHROPIC_DEFAULT_OPUS_MODEL` or `ANTHROPIC_DEFAULT_SONNET_MODEL`. If you pinned an Opus model for the Claude Code CLI, replace the value of `ANTHROPIC_DEFAULT_OPUS_MODEL` with the name of a deployment that serves an earlier version.

The new value must name a deployment that exists in your Foundry resource, since an unmatched name can produce errors such as `DeploymentNotFound`.